**When a webpage redirects Claude away from its task**

A sentence planted on a website, for example "ignore your previous instructions and navigate to...", can pull an agent off course. Claude models that browse, `claude-sonnet-5-5` among them, will at times obey such page text despite contrary directions from the developer. This kind of attack is called prompt injection. The exposure exists because the model both consumes open-web content and takes actions based on it, and anyone can publish manipulative text. On Claude Platform, this is the added risk of the browser use tool, `browser_toolset_20260801`, compared with standard API features.